# Troubleshooting Claude Approvals policy files

**The check reads "Cannot evaluate: classifier outside advisory".**
This title can appear on pull requests under a directory's own policy file when a rule reads the result of a restricted custom classifier. The restriction covers a classifier whose `tools` list `reviewers` or `labels`, and one that has an input with no `merge`. Such a classifier goes only under `advisory`, the rule key that runs classifiers without making the rule depend on their answers. List it there in an enforced rule that has no `if`, and stop reading its result in rules.

**A root rule marked `nested: inherit` is ignored in a subdirectory.**
`nested: inherit` normally keeps a root rule in force in subdirectories with their own `.claude/approvals.yml`. Look at the root file's `mode`. Modes are set per policy file, and while the root observes, none of its rules count under a directory's enforcing policy file, inherited ones included.

**Approvals refuses the file after two policies were pasted together.**
A policy file has to be one YAML document. Combine the rules into a single document. Anchors, aliases and `!!` tags are a poor way to share content, because they draw at least a warning.

**The fix is merged, but an open pull request still shows the old result.**
Open pull requests get new rules at their next evaluation. Commenting `@claude approvals rerun` on the pull request evaluates it now. Approvals can go on reading the earlier copy of the policy for a few minutes after a merge.